A property-management company keeps all of its service passwords in one central store that its operations team already runs. Its leasing agent needs logins for several vendor systems, and the developer dislikes having those values live in a second place.

On self-hosted Claude Managed Agents, the optional secret manager feature fits this need, and the hosted service has no such option. With it, the server stores the secrets of new vault credentials in your own secret manager instead of in the server's database.

The feature is defined for new credentials, so the developer should set it up before creating the leasing agent's vendor credentials. One behavior needs watching afterward: if a deletion in the secret manager fails, the request to archive or delete the credential still succeeds, and the failure shows in the server's log.